Three cautions apply when linking a cloud session in the Claude Enterprise Compliance API to the Cowork scheduled task behind it. The session offers an ID alone, never the task's name or schedule. The ID can outlive the task, so it may refer to something that is gone. An absent ID proves only that nothing was recorded, not that no task started the session or ran in it. The ID begins with `trig_` and appears on the remote session as `scheduled_task_id`.